Amira teaches a coding club and wants a short Python demo in which a bot answers a question and then handles a follow-up. Claude on Amazon Bedrock stores no messages, so her script grows a list and resends all of it. The order is: start empty, add the question, get an answer, append that answer as an assistant message, add the follow-up and call again. Below, `client` is her Bedrock client and `model_id` identifies the Claude model.

```python
def add_user_message(messages, text):
    messages.append({"role": "user", "content": [{"text": text}]})

def add_assistant_message(messages, text):
    messages.append({"role": "assistant", "content": [{"text": text}]})

def chat(messages):
    response = client.converse(modelId=model_id, messages=messages)
    return response["output"]["message"]["content"][0]["text"]

messages = []
add_user_message(messages, "What's 1+1?")
answer = chat(messages)
add_assistant_message(messages, answer)
add_user_message(messages, "And 3 more added to that?")
answer = chat(messages)
print(answer)
```

The second `chat(messages)` call carries all three messages, which gives Claude the full context.